Checking which model an agent uses is possible from a list of Claude Managed Agents agents on Amazon Bedrock (beta), because each entry shows the model's ID. Checking the model's other settings is not, since they become visible only when the agent is retrieved. The ID-only form of the model that a list returns is the type `BetaManagedAgentsBedrockAgentListItemModel`.